**Opus 4.6 with `budget_tokens`: why no thinking between tool calls?**

On Claude Opus 4.6 (`claude-opus-4-6`), only adaptive thinking interleaves. Interleaved thinking is the Claude API feature in which Claude thinks between tool calls and reasons about each result. A request with `budget_tokens` uses manual extended thinking (`type: "enabled"`), which this model supports as a legacy mode, without interleaving.

The `interleaved-thinking-2025-05-14` beta header isn't the fix here. It enables interleaving for manual extended thinking on Claude Sonnet 4.6, Claude Opus 4.5, Claude Sonnet 4.5 and Claude Haiku 4.5. For Claude Opus 4.6, send `thinking: {"type": "adaptive"}`, which interleaves automatically, and steer depth with effort, for example `output_config: {"effort": "medium"}`.